A strategy analyst has connected his AI agent to the company's databases. He still needs a way to tell it how his team studies rivals: which sources to check and how to combine them into one report. He wonders whether another connection would solve that.

According to Anthropic, two different problems are involved. MCP servers connect an agent to external tools and data. Agent Skills, folders of instructions, scripts and resources that an agent loads on demand, give it the procedural knowledge to use those connections well. The analyst already has access, so the missing part is a skill.

The two work together. Anthropic's own example is a competitive analysis skill that might coordinate web search, internal databases reached via MCP, Slack message history and Notion pages to synthesize a comprehensive report.